Binary files are supported in Claude Managed Agents, which is in beta. A binary file is mounted in the session's sandbox through the same `resources` array used for source code, data files and documents, with an entry of type `file` that carries its `file_id`. Once the file is in place, the agent can process it with tools appropriate to that format.